Anthropic Human Review settings, along with storage and retention settings, come from the workspace without Enterprise Frontier Safeguards (EFS) once a platform on Claude Platform sends a customer's traffic through it. That workspace applies its own configuration for all three and makes no use of the customer's own bucket or key. When the customer holds their own bucket, the platform asks them before it moves their traffic off EFS.